An administrator who wants users of Claude Desktop on third-party (3P) to attach folders only from approved locations lists those locations as roots in the managed configuration. A user can then pick, as a workspace folder for a session, only a folder that sits inside one of the listed roots. For a personal working folder plus a shared projects volume, the list is `["~/Documents/Claude", "/Volumes/Shared/Projects"]`. The key that holds this list is `allowedWorkspaceFolders`.